**Moving cache markers onto the newest tool results**

To keep cache breakpoints on the latest tool results of a computer use agent without exceeding the Claude API's limit of four, the old markers must be wiped before new ones are set. The code below does both steps: a first pass strips `cache_control` from all blocks, and a backward pass assigns `{"type": "ephemeral"}` to up to three `tool_result` blocks by default. Anthropic published it as `set_trailing_cache_control` in "Best practices for computer and browser use with Claude" (May 13, 2026).

```python
def set_trailing_cache_control(messages, max_breakpoints=3):
    for msg in messages:
        for block in msg.get("content", []):
            if isinstance(block, dict):
                block.pop("cache_control", None)

    placed = 0
    for msg in reversed(messages):
        for block in reversed(msg.get("content", [])):
            if placed >= max_breakpoints:
                return
            if isinstance(block, dict) and block.get("type") == "tool_result":
                block["cache_control"] = {"type": "ephemeral"}
                placed += 1
```